A document or chat that runs very long, an assumption that an AI model will carry things over from an earlier session, and a key detail placed midway through lengthy input are all troubles connected to the context window. That window is the model's fixed-size workspace, and the model cannot attend to anything outside it. In Claude Academy's AI Capabilities and Limitations course, these three cases together make up the limitation zone of Working Memory.